**Where does my spreadsheet or email content actually go when I ask Claude about it in Office?**

Claude for M365 sends your conversation text, your attachments, and the document content Claude is asked to work with to the model endpoint that your deployment is configured for. The model endpoint is the service that runs Claude and returns its responses. Which endpoint that is depends on how your organization set up the add-in. In a third-party platform deployment, it is the organization's own Vertex AI, Bedrock, Azure, or gateway endpoint. Chat history is saved on your device, but the content Claude works on still has to travel to that endpoint for Claude to respond.